**Effort and quality: only weakly monotone**

The effort axis of a Claude model × effort grid orders settings from low to high, but quality along it is only weakly monotone. In one measured model family, the high notch came in below low on single-run screens. The difference was a tie within the measured ~±6 noise band, and high effort used 1.7× the tokens. For this reason the staircase walk, the boundary-tracing search for the cheapest acceptable cell, never leans on quality increasing with effort.